The Flipsnack connector for Claude, which works with the digital flipbook collections in a Flipsnack account, runs on Flipsnack's own API. To use it, a person signs in with their Flipsnack account through OAuth. Every call that the connector makes is then limited to the account that was used to sign in. Admin access to a Flipsnack workspace on a paid plan is also required.